**Q: Beyond the bucket-related permissions, what IAM actions do I need to add resources and enable Enterprise Frontier Safeguards on a Claude Platform on AWS workspace? We also plan to bring our own key.**

The first two parts of setup are adding cloud resources and turning on Enterprise Frontier Safeguards (EFS, in beta) for a workspace. They call for these eight actions, which appear on the "IAM actions for Claude Platform on AWS" page:

- `AssumeConsole`
- `CreateWorkspace`, `ListWorkspaces`, `GetWorkspace`, `UpdateWorkspace`
- `RegisterKey`, `ListKeys`, `GetKey`

Your own key adds a requirement. To attach a customer-managed key, which you create in AWS KMS, you also need the KMS permissions for that key. Attaching it to the workspace is permanent.